A customer service representative at a fabrication shop receives one email with six drawings attached. Two parts are wanted sooner than the others, and one is a part the customer orders every year. She wonders whether to log six requests or one.

The intake form contract in the claude-for-manufacturing plugin answers: one. A multi-attachment RFQ (request for quote) is one inquiry with several line items, never several inquiries, and the form has one row per part.

Differences between the parts are held on the rows. The `required_delivery` field is a date or null set per line, because lines can differ, so the two urgent parts carry their own dates. For the repeat part there is the optional `eau` field, a number or null that holds estimated annual usage.